Setting a spend limit on any channel, private channels included, takes either the channel's Slack link or its channel ID. According to the changelog entry for Claude Code 2.1.286, this is done in admin settings, on the spend limits page for Claude Tag, through a newly added button labeled Add channel.